Tomás administers the machines for a small engineering team and is writing a setup checklist for a new agent project in TypeScript. His draft has two steps: install Claude Code on each machine, then add the npm package that the developers import.

The first step is unnecessary in most cases. The TypeScript Agent SDK, published as `@anthropic-ai/claude-agent-sdk`, bundles a native Claude Code binary for the platform it is installed on. The binary ships as an optional dependency of the package, so most installs need no separate Claude Code install.

"Most" is not "all", however. Some installs do still need Claude Code installed separately, and the install note in the Agent SDK quickstart says which ones. Tomás can check his team's setup against that note before he drops the step from the checklist.